QuickDesign's avatar reference, part of the quickdesign plugin in anthropics/claude-plugins-community, takes a clear position on user-generated-content (UGC) ads whose appeal is real-creator authenticity. For those ads it names edit-style prompting, which asks the image model to modify the creator's photo, as the correct default. Compose-style prompting, which asks the model to build a fresh frame, is what it calls "the regression" in that case.